**What happens when web fetch hits a link to something like an archive instead of a webpage?**

Claude's web fetch tool can return content that is neither text, HTML nor PDF, and a ZIP file is one example. For that kind of content, the API estimates whether it will fit in what remains of the context window. If the estimate says it won't, the result can come back as an error with the code `content_too_large`.

There is one exception. The check is not applied to fetches made from dynamic filtering, where Claude runs code to filter fetched content before it reaches the context. Dynamic filtering requires `web_fetch_20260209` or later and is available with Claude 4.6 and later models and Claude Mythos Preview.